Advisors are models that give guidance to the executor, the model doing the actual work. In an eval-driven search to lower a Claude app's cost, they pay when the executor is genuinely weak, sitting below the lead model's tier. The benefit has a floor, so it does not extend to executors of any weakness whatever. This case is one of the documented exceptions that make a multi-model topology, or team of models, worth a task-shape preflight, even though such teams are usually never adopted.